**Question:** We're writing an internal admin tool in Go and would love to manage our Anthropic organization's webhooks from it. Does the Anthropic Go SDK cover that, and what can it do?

**Answer:** It does, in beta. The service `client.Beta.Organization.Webhooks` in anthropic-sdk-go manages organization webhook endpoints under the path /v1/organizations/webhooks, and it offers six methods:

- `New` creates an endpoint.
- `Get` reads one endpoint.
- `Update` changes an endpoint.
- `List` returns the organization's endpoints.
- `Delete` removes an endpoint.
- `RegenerateSigningSecret` regenerates an endpoint's signing secret.

`New` and `List` take a context and a params struct. The other four also take a `webhookEndpointID` string that identifies the endpoint to act on.